# Troubleshooting: names are missing from Compliance API file activities

These entries cover blank names in results from `GET /v1/compliance/activities`, the activity feed of the Claude Compliance API.

## `filename` is empty on `claude_file_access_failed`

This activity records a user being denied access to a file in Claude.ai. Its `filename` field is deprecated and must not be used. It is always empty, because the file's display name is left out intentionally. Work from the identifiers: `claude_file_id` (for example "claude_file_01HX...") is the file, and `claude_artifact_id` or `claude_project_id` shows the artifact or project it was accessed through, if there was one.

## `filename` has no value on `claude_file_exported`

The field is deprecated here too and is no longer populated. When the activity includes `claude_file_id`, resolve the name through the Compliance API files endpoint.

## An export has no `claude_file_id` to look up

An ID exists only for a file with a stored file record. Files that live only inside a session have none, and sandbox and desktop exports carry no file ID. The record can still give context. `export_destination` reports "connector", "device", "google_drive" or "unspecified", and `claude_chat_id` names the chat when the export originated in one.

## A Microsoft Purview label has no `label_name`

Sensitivity labels reach the feed in the `purview_sensitivity_labels` field of `claude_file_text_extracted` activities. `label_name`, the name the file gives the label (256 characters at most), is not returned in the Activity Feed. It is returned only in file metadata and on the files of chat messages. Even there it can differ from the display name in Microsoft Purview, so look the display name up by `label_id`.